Every request that Aiko, a grants officer at a small foundation, types to an AI tool begins with background: who her program leads are, which funding rounds are open, and what her team's internal terms mean. A coworker down the hall would need none of that. She wonders whether Claude could come to know her workplace in the same way.

The marketplace listing for the Productivity plugin describes this aim directly: "Claude learns your people, projects, and terminology so it acts like a colleague, not a chatbot." The three things learned match what Aiko keeps retyping. The learning is held in the plugin's workplace memory, one of its three components alongside task management and a visual dashboard. Aiko would run `/start` to initialize memory, and later run `/update`, which checks for memory gaps.